Absent and false mean different things when deciding whether to continue a refused Claude response on another model. If the flag is missing, which can happen on some cloud platforms, the code should still try the continuation with the credit token. If the flag is explicitly `false`, the code starts with the unchanged original messages instead. A bare Python `if` on the value can't tell those cases apart, so recovery code for the fallback credit beta (`fallback-credit-2026-07-01`) tests the `stop_details` field this way: `details.fallback_has_prefill_claim is not False`.